**Worker is polling fine, session still stuck. What else?**

*Self-hosted Claude Managed Agents. I've confirmed that the process that runs tools is polling the right environment, so as far as I know a stall shouldn't be possible.*

A missing worker is one cause of a stalled session, but there is a second. A session on self-hosted Claude Managed Agents also stalls when its memory stores fail to mount. Since you've already ruled out the worker (the process that runs tools such as `bash`), check whether this session uses memory stores and whether they mounted. For future stalls, keep both checks on your list: a worker polling the session's environment, and the session's memory stores mounting successfully.